Suppose your TypeScript code needs one finished message from Claude with `max_tokens` above 21,333. Sent without streaming, such a Messages request makes the Anthropic TypeScript SDK throw an `AnthropicError`, because the estimated time is over 10 minutes. The recommended answer is to stream the response and collect the whole result at the end, which `finalMessage()` does on a stream from `client.messages.stream()`.

```typescript
const client = new Anthropic();

const stream = client.messages.stream({
  max_tokens: 25000,
  messages: [{ role: "user", content: "Explain sorting algorithms in depth" }],
  model: "claude-opus-5-6"
});
const message = await stream.finalMessage();
console.log(message.content);
```

To handle each event yourself, `stream: true` is the alternative.